**Worked example: a /format command built on an MCP prompt**

Claude Academy's Introduction to Model Context Protocol course builds a command that converts a document to markdown. The command rests on an MCP prompt, which is a pre-built instruction template defined on an MCP server.

From the user's side, the steps are short. Typing `/` lists the available commands. The user selects `format` and supplies a document ID, which gives `/format doc_id`. Claude then follows the pre-built prompt to read the document and reformat it, and the result is clean markdown with proper headers, lists and formatting.

On the server, a Python function produces those instructions (`mcp` and `Field` are assumed to be in scope):

```python
from mcp.server.fastmcp.prompts import base

@mcp.prompt(
    name="format",
    description="Rewrites the contents of the document in Markdown format."
)
def format_document(
    doc_id: str = Field(description="Id of the document to format")
) -> list[base.Message]:
    prompt = f"""
Your goal is to reformat a document to be written with markdown syntax.
The id of the document you need to reformat is:
<document_id>
{doc_id}
</document_id>
Add in headers, bullet points, tables, etc as necessary. Feel free to add in structure.
Use the 'edit_document' tool to edit the document.
"""
    return [
        base.UserMessage(prompt)
    ]
```

Suppose the user enters `/format report.pdf`. The `doc_id` argument, described through `Field`, receives `report.pdf`, and the f-string places that value between the `<document_id>` tags. The last line of the text directs Claude to the `edit_document` tool for making the changes.

The function returns a list of messages, and that list goes directly to Claude. Here it holds a single user message, but a prompt that needs a more complex conversation flow can return several user and assistant messages.